For people to sign in as themselves to Claude Platform on AWS from Claude Desktop on 3P, the app needs four IAM Identity Center details. The access portal address, like `https://d-xxxxxxxxxx.awsapps.com/start`, goes in **AWS SSO start URL** (`inferenceBedrockSsoStartUrl`). The 12-digit account number goes in **AWS SSO account ID** (`inferenceBedrockSsoAccountId`). A permission set name like `ClaudeInference` goes in **AWS SSO role name** (`inferenceBedrockSsoRoleName`). IAM Identity Center may be turned on in a region other than the workspace's, so its region has a separate field, **AWS SSO region** (`inferenceBedrockSsoRegion`).